Three settings without defaults are required for the egress gateway of self-hosted Claude Managed Agents:

- `egress.gateway_key_file` (`CMA_EGRESS__GATEWAY_KEY_FILE`) is the path of a file containing the key that the gateway presents to the server.
- `egress.ca_cert_file` (`CMA_EGRESS__CA_CERT_FILE`) is the path of the PEM certificate of the gateway's certificate authority.
- `egress.gateway_proxy_address` (`CMA_EGRESS__GATEWAY_PROXY_ADDRESS`) is the `host:port` where sandboxes reach the gateway's proxy port.

Set them only alongside `egress.gateway_enabled: true`, because the server doesn't start with them otherwise.